# Choosing the `-i` argument for sandbox ping rules

Some Kubernetes network plugins let pings slip past network policies, and kube-router in k3s is a known case. On such a cluster, code inside a sandbox pod of self-hosted Claude Managed Agents (the pod that runs a session's tools) can pack data into a ping to any address. Changing `egress.mode` among `closed`, `gateway` and `publicInternet` does not help. The fix is a pair of firewall rules on the sandbox nodes that drop echo requests:

```bash
iptables -w -t mangle -I PREROUTING 1 -i veth+ -p icmp --icmp-type echo-request -j DROP
ip6tables -w -t mangle -I PREROUTING 1 -i veth+ -p ipv6-icmp --icmpv6-type echo-request -j DROP
```

The part that varies between clusters is the interface after `-i`. Run `ip link` on the node, look at the pods' interfaces, and decide:

1. **They have a `master`.** Write the master's name instead of `veth+`, with no plus sign left over.
2. **They have no `master`, and their names start with `veth`.** Keep `veth+`.
3. **They have no `master` and another prefix.** Substitute that prefix for `veth`, leaving the `+`.

On k3s, where the master is `cni0`, case 1 gives:

```bash
iptables -w -t mangle -I PREROUTING 1 -i cni0 -p icmp --icmp-type echo-request -j DROP
ip6tables -w -t mangle -I PREROUTING 1 -i cni0 -p ipv6-icmp --icmpv6-type echo-request -j DROP
```

Use the same interface in both lines, since one handles IPv4 and the other IPv6. Each sandbox node needs the pair now and again at every boot. To verify the choice, ping one sandbox pod from another again and look for `100% packet loss`.